**Where `pod-security.kubernetes.io/enforce=restricted` belongs**

When preparing a Kubernetes cluster for the sandbox recipe in anthropics/anthropic-cli, the label `pod-security.kubernetes.io/enforce=restricted` goes on the namespace that will receive the sandboxes. Both creating that namespace and labelling it are your steps, and they come before the Helm install. They are among the prerequisites of the `cma-sandboxes` chart, which leaves the namespace to the operator instead of making it.